**Confirming that a cached system message was reused**

To check whether a follow-up Claude Messages API request hit the prompt cache, compare its usage figures with the expected pattern. Provided it arrives within the cache lifetime and reuses the system message marked with `cache_control`, no cache creation occurs, so `cache_creation_input_tokens` reads 0. Only the user message is counted in `input_tokens`. The whole system message shows up as a cache read, under the field `cache_read_input_tokens`.